When tool arguments fail to parse, a language-learning app sends Claude the garbled text with no label. Its developer also tried sending just the word "error", which discarded the text that she later needed to track down the problem.

For fine-grained tool streaming on the Claude API, where `eager_input_streaming` lets unvalidated input through, a small wrapper handles both issues. The `content` of a `tool_result` block, the client's reply to a tool call, is not required to be JSON. Still, placing the raw string in a JSON object under one key is helpful:

```json
{
  "INVALID_JSON": "<the unparseable input you received>"
}
```

The key tells Claude unambiguously that the client received invalid JSON, and the value keeps the original input for debugging. She serializes this object to a string, uses it as the `content`, and sets `is_error` to `true`.